Chrome 80, Firefox 75 and Safari 14 are the lowest browser versions to check for when a web video integration fails and the browser itself is a suspect; later versions of each count as supported. Those minimums are the ones the partner-built Zoom plugin's Video SDK web troubleshooting guide, in the anthropics/knowledge-work-plugins repository, lists for the Zoom Video SDK for web.